**Marker validation of scANVI predictions**

Marker validation in the scvi-tools label transfer reference (bio-research plugin, Anthropic's knowledge-work-plugins repository) tests predicted cell types against known marker genes: CD3D and CD3E for T cells, CD19 and MS4A1 for B cells, CD14 and LYZ for monocytes. For each type it prints the mean expression of each marker among cells predicted as that type. Types with no predicted cells and genes missing from `adata_query.var_names` are skipped.

```python
markers = {
    'T cells': ['CD3D', 'CD3E'],
    'B cells': ['CD19', 'MS4A1'],
    'Monocytes': ['CD14', 'LYZ']
}

for ct, genes in markers.items():
    ct_cells = adata_query[adata_query.obs['predicted_cell_type'] == ct]
    if len(ct_cells) > 0:
        for gene in genes:
            if gene in adata_query.var_names:
                expr = ct_cells[:, gene].X.mean()
                print(f"{ct} - {gene}: {expr:.3f}")
```